**How to set up Python for Claude Managed Agents and create a cloud environment**

Claude Managed Agents is driven from Python through the Anthropic SDK, under the `client.beta` namespace. Install the package first:

```bash
pip install anthropic
```

Next, import it and build a client. With no arguments, the constructor finds credentials on its own. It accepts an `ANTHROPIC_API_KEY` environment variable, an `ANTHROPIC_AUTH_TOKEN` environment variable, or a profile created by running `ant auth login`. For work on your own machine this is the preferred form, because no key is written into the code.

```python
import anthropic

client = anthropic.Anthropic()
```

A second form exists for the situation where one particular key has to be injected: `anthropic.Anthropic(api_key="your-api-key")`. Reserve it for that case.

Every session you start later refers to an environment by its ID. The call below creates a cloud environment whose networking type is `limited`, with package managers and MCP servers allowed:

```python
environment = client.beta.environments.create(
    name="my-dev-env",
    config={
        "type": "cloud",
        "networking": {"type": "limited", "allow_package_managers": True, "allow_mcp_servers": True},
    },
)
print(environment.id)  # env_...
```

The printed identifier begins with `env_`. Keep it, because `client.beta.sessions.create` takes it as `environment_id`.

Creating an environment in code suits cases where provisioning has to be programmatic. Otherwise, the recommended route is to describe environments and agents in version-controlled files and sync them with the `ant apply` command.